**Everyone on my team should have the same `ant` CLI release. Can the curl installer target an exact version?**

It can. Pick the version you want from the GitHub releases page for Anthropic's `ant` CLI, at github.com/anthropics/anthropic-cli/releases, and append it to the curl install command. The end of the pipeline changes from `sh` to `sh -s` followed by the version number. For version 2.24.0 the full command is:

```bash
curl -fsSL https://platform.claude.com/install/ant.sh | sh -s 2.24.0
```

Share that one line with the team, swapping `2.24.0` for the release you chose, and each person who runs it installs that version of the Claude API command-line tool.